**Migration guide: from one Claude call per comment to one call per group (Python)**

A Python moderation script that calls the Claude API inside a loop sends one request for each comment. Anthropic's content moderation guide shows that style in `moderate_message_with_definitions` and a grouped style in `batch_moderate_messages(messages, unsafe_categories)`. Moving from the first to the second involves the following points.

**1. Collapse the loop.** The batch function receives the full list and moderates it with a single `client.messages.create` call. Its one user prompt contains the messages together with the unsafe content categories.

**2. Label each message.** A lone `<message>` tag becomes a numbered series. Each tag takes the list index as its ID, and the joined string goes between `<messages>` tags in the prompt.

```python
messages_str = "\n".join(
    [f"<message id={idx}>{msg}</message>" for idx, msg in enumerate(messages)]
)
```

**3. Raise the output limit and keep the model.** Both versions use `claude-haiku-4-5-20251001`, the Haiku model, chosen for lower costs. The single-message version sets `max_tokens=200`, and the batch version lifts that to `max_tokens=2048` to handle batches. In the request below, `client` is the Python SDK client and `assessment_prompt` is the finished prompt string.

```python
response = client.messages.create(
    model="claude-haiku-4-5-20251001",
    max_tokens=2048,
    messages=[{"role": "user", "content": assessment_prompt}],
)
```

**4. Leave the parsing lines alone.** The two functions read the reply identically: they find the first block in `response.content` whose type is `"text"` and decode it as JSON.

```python
text_block = next(block for block in response.content if block.type == "text")
assessment = json.loads(text_block.text)
```

The decoded object does differ. The single-message prompt asks for a Boolean `violation` field, whereas the batch prompt asks for a `violations` array, so the code that consumes the result needs updating.